A postdoc who runs cell assays has started using Claude between experiments, but her use is scattered: a question here, a pasted paragraph there. She wants some structure, and she has only short gaps in her day, such as the wait while a centrifuge spins.

AI Fluency for Scientists, a Claude Academy course currently in beta, suits that schedule. It is a structured program on approaching scientific work in an AI-fluent way. The course has 40 lessons and runs about 3 hours in total, and each lesson takes 2 to 7 minutes, so one fits into a centrifuge run. Most lessons are hands-on exercises done in Claude itself. One limit matters if she wants something for her CV: the course awards no completion badge.